**Q: Input validation for MCP tools in mcp-builder: which library?**

That depends on the language. Anthropic's mcp-builder skill, a guide in the anthropics/skills repository for building MCP (Model Context Protocol) servers, says a tool's input schema should use Zod when the server is written in TypeScript and Pydantic when it is written in Python.

Choosing the library is only one of three instructions for the input schema. The skill also says to include constraints and clear descriptions, and to add examples inside the field descriptions. These instructions apply to each tool the server implements and belong to Phase 2 (Implementation) of the skill's four-phase workflow.